Mireille, a consultant, inherited a client's large Terraform repository and needs a checklist of the lines she must rewrite before upgrading.

Anthropic Terraform provider 0.2.0 (2026-12-15) changed several settings from strings to objects, so `permission_policy = "always_ask"` becomes `permission_policy = { always_ask = {} }`. The writable settings affected are:

- On `anthropic_beta_agent` and `anthropic_beta_bedrock_agent`: `model.effort`, every `permission_policy`, and `user_input` under `web_fetch.url_sources`.
- On `anthropic_beta_agent` only: `inline_agents` under `multiagent`.
- On `anthropic_beta_claude_tag_slack_channel` and `anthropic_beta_claude_tag_slack_workspace`: `settings.guest_policy` and `settings.reply_mode`.
- On `anthropic_compliance_settings`: `state`.

For each one, Mireille puts the old value, in lower case, as the name inside the braces. Any 0.1.0 string she misses makes `validate` and `plan` say "object required, but have string". Some read-only and data source attributes changed in the same release, so she checks expressions separately.